**Ran `/claude-api user-profiles` in Claude Code and the diff looks fine. Am I finished?**

The code is handled, but the linking may not be. That Claude Code subcommand adds user profiles, which attribute requests to your end customers, to your codebase. It places each user profile ID where your cloud platform expects to find it. What it leaves alone is linking: it doesn't link accounts, projects, or organizations for you.

On Amazon Bedrock, for instance, each AWS account that sends user profile IDs has to be linked first to the organization that creates the profiles, and that step is yours. Choose that organization carefully, since you can't unlink an account or project yourself afterwards.